**Q: Our router picks among several Claude models. I need the exact IDs that can take the progress-update reminder setup so I can build an allowlist.**

**A:** Nine model IDs are listed for this pattern, in which your loop counts silent tool-calling steps and then asks Claude for an update. It is in beta, under the header `thinking-display-updates-2026-08-18`.

| Family | Model IDs |
|---|---|
| Fable | `claude-fable-5-2`, `claude-fable-5-1`, `claude-fable-5` |
| Mythos | `claude-mythos-5-2`, `claude-mythos-5-1` |
| Opus | `claude-opus-5-6`, `claude-opus-5-5` |
| Sonnet | `claude-sonnet-5-6`, `claude-sonnet-5-5` |

On data handling, the pattern is eligible for zero data retention (ZDR), with restrictions that apply to Covered Models. If `claude-sonnet-5-5` is on your list, hold reminders to two or three per quiet turn, because Claude Sonnet 5.5 can read frequent text after tool results as a prompt injection.